**Refusal planning applies to the newest starting models too**

Planning for refusals, together with setting up a fallback, is a step in every Messages API migration to Claude Opus 5.6. Recent models get no exemption: it applies from Claude Opus 5.5 and Claude Sonnet 5.6 just as it does from Claude Opus 4.1. A related step exists for teams coming from Claude Sonnet 5.5 or Claude Sonnet 5.6, who should replace any Sonnet model they name as a fallback or an advisor.